**When to use a Claude Code hook**

Hooks are the Claude Code extension that runs something at a lifecycle event, independent of Claude's judgment. Choose a hook when two conditions hold: the action must happen the same way every time, and it doesn't need Claude to think. Typical uses are linting after edits, formatting on save, blocking unsafe commands such as `rm -rf /`, logging, and notifications such as posting a Slack message when a session ends.